In patent mode, the `/claim-chart` skill from the litigation-legal plugin in Anthropic's claude-for-legal repository colors spreadsheet cells according to each element's state. White marks `mapped`. Yellow covers `construction-dependent`, `partial` and DOE (doctrine of equivalents). Orange marks `needs-evidence`, and red marks `not-found`. Patent mode is chosen with the `--patent` flag and produces infringement, invalidity or review charts for asserted patent claims.